A QA tester at a software vendor is writing a mock for an admin dashboard's "remove from group" button and needs to know what success looks like. The button calls the Claude API's Remove RBAC Group Member endpoint, `DELETE /v1/organizations/rbac_groups/{rbac_group_id}/members/{user_id}`, part of the RBAC Groups API that only Claude Enterprise organizations can use.

A successful removal answers with HTTP 200 and a JSON body such as this one:

```json
{
  "rbac_group_id": "rbac_group_012rppKaSVsmTo6NqRDXQXNF",
  "type": "rbac_group_member_deleted",
  "user_id": "user_01WxYzAbCdEfGhJkMnPqRsTu"
}
```

The body is a `DeletedRBACGroupMember` object. The two IDs are sample strings, while `type` always has the value shown. The mock should not return this success for groups with source type `"scim"`, provisioned by an identity provider, because the API cannot modify their membership.